Priya trains new administrators at a software consultancy, and she is writing a handout on the one-page overview of security settings in Claude Enterprise. She wants to say that every Enterprise organization has it switched on from the start, but she checks for exceptions first.

There is one to include. The overview is called Security Center, and Anthropic's Claude changelog, which announced its general availability on Claude Enterprise, says it is off by default for HIPAA-ready organizations.

Her handout should therefore carry two statements. First, Owners, the Primary Owner, and members whose custom role includes Security posture access can open Security Center in Organization settings > Security posture on the web. Second, in a HIPAA-ready organization the default state of Security Center is off, so administrators there should not assume that it is already on.